**Questions and Answers: Permissions, Schedules and Contacts in Versine**

*Who decides what Claude can do with the Versine plugin?*
The user decides. Versine, a money plugin on the Claude marketplace, gives users fine-grained permissions that determine what Claude may do. These permissions are set from the settings of the Versine app. The plugin's tool list also includes a tool named `get_permissions`.

*Does Versine offer scheduled payments and requests?*
It has six scheduling tools. Three are named for settle-ups: `schedule_settle_up`, `list_scheduled_settle_ups` and `pause_scheduled_settle_up`. The other three are named for requests: `schedule_request`, `list_request_schedules` and `stop_request_schedule`. A payment that repeats every month is one of the uses given in the Versine listing.

*Which tools deal with the people a user pays?*
Versine has four contact tools, which are `add_contact`, `find_contact`, `list_contacts` and `update_contact`.

*What other tools does the plugin include?*
Besides `get_permissions` and the tools for paying, requesting, scheduling and contacts, Versine lists `get_balance`, `get_gifts`, `get_status`, `list_activity`, `list_my_actions` and `submit_feedback`.

*Are permissions the only control the user has?*
No. Permissions define what Claude may do, and approval is a separate step. According to the Versine listing, nothing leaves the account until the user has reviewed it and approved it with their passkey in the Versine app.